Walking through a long list of local sessions in the Claude Compliance API is a one-way process: a client can advance to later pages, but no cursor leads back to an earlier one. Each response of `GET /v1/compliance/apps/sessions/local` supplies a token beginning with `page_`, and the client hands it back unchanged in the `page` query parameter. A null token marks the last page. The field that carries this token is `next_page`. Its contents should not be interpreted, because the format can change at any time without notice.